While reviewing a colleague's pull request for a fitness-class app, Marek notices that the object meant to listen to the video call is attached at the very end of the connection code. He wants a reference for where it belongs. The Zoom plugin for Claude, a partner-built plugin in the anthropics/knowledge-work-plugins repository, has an Android join example in its Video SDK skill that places this object, the session listener, between two other steps:

```kotlin
val initResult = videoSdk.initialize(initParams)
check(initResult.isSuccess) { "SDK init failed" }

videoSdk.addListener(sessionListener)

val joinResult = videoSdk.joinSession(
  sessionName = sessionName,
  userName = userName,
  token = token
)
```

Registration with `videoSdk.addListener(sessionListener)` happens only once `videoSdk.initialize(initParams)` has succeeded, and it happens before `videoSdk.joinSession(...)` is called. With that order, the listener is already attached when the join starts. Marek asks his colleague to move the line up.